CoCounsel Legal, the plugin that brings Westlaw Deep Research into Claude, produces reports that cite several kinds of legal material. These are case law, statutes, regulations, administrative materials, Practical Law, secondary sources and current awareness content. JD Supra is named as part of the current awareness content. The plugin's README says it can be used for any question answerable from these materials.